**Keeping a branch tended without writing instructions**

To have Claude finish leftover conversation work, then handle review comments, failed CI runs and merge conflicts on the current branch's pull request, and finally hunt bugs or simplify code when nothing else is pending, type `/loop` in Claude Code with no prompt. That ordered routine is the built-in maintenance prompt, used unless a `loop.md` file replaces it. Before any run pushes or deletes something, the session's permission checks apply. Version v2.1.248 or later is needed with feature-flag fetching turned off and on Amazon Bedrock, Claude Platform on AWS, Google Cloud's Agent Platform or Microsoft Foundry.